The synthesize-research skill is part of Anthropic's product-management plugin, published in the GitHub repository anthropics/knowledge-work-plugins. It turns interview notes, survey responses and feedback into structured insights. One of its tips to Claude reads "Let the data speak." Claude is told not to force the findings into a narrative that was decided in advance, so that the themes and conclusions come from what the research material contains.